Producing a Claude Code productivity report automatically each week takes two steps in a script: collect metrics, then hand them to Claude. Collection calls the Prometheus query endpoint and stores the `jq`-filtered result:

```bash
METRICS=$(curl -s "http://localhost:9090/api/v1/query?query=..." | jq '...')
```

Generation passes that variable into a prompt relying on the Linear MCP integration:

```bash
claude -p "Using the Linear MCP, analyze our team's velocity... $METRICS ..."
```

Both the query and the filter are left as placeholders to fill in. The anthropics/claude-code-monitoring-guide repository offers this as a bash template named `weekly-report.sh`.